Qlik, a Claude Marketplace listing that connects to a Qlik Cloud tenant, supports both asking questions of data and building dashboards from it. Users can query and filter data with natural language. Dashboards are built by creating three kinds of element that the listing names: sheets, charts and KPIs (key performance indicators).